Misuse of sensitive data can come from human users or from AI agents. Real-time protection against both, applied directly on the endpoint, is what Bold Security offers as a Claude Compliance API integration. In a Claude Enterprise organization, the Primary Owner must enable the Compliance API before an access key is created and the instance is connected to Bold Security. Claude Platform customers contact their Anthropic sales team instead.